**A review plan for a new Agent Sandbox controller version**

Farid, a site reliability engineer, has to write the change plan for updating the component that starts his company's agent pods. His draft reads "apply the new version, watch the dashboards". The component is the Agent Sandbox controller, which creates every pod for self-hosted Claude Managed Agents sandboxes on Kubernetes, and a move to a new version calls for three steps:

1. Compare the new version's ClusterRoles and bindings with those of the version currently running.
2. Read its release notes for changes to `SandboxTemplate`, `SandboxClaim`, `Sandbox` and the network policy that the controller manages.
3. Upgrade a cluster that serves no sessions first, run `preflight` there, and run one session.

The `preflight` check reads the template as the cluster stores it and dry-run-creates a sandbox. Farid rewrites the plan so that the idle staging cluster goes first.